# Four misconceptions about the MCP connector

The MCP connector is a beta feature that links Claude Messages API requests to remote MCP servers. Each server is configured by an `mcp_toolset` entry in `tools`.

**"A server's tools stay the same once a conversation starts."** A server can change its tools at any time. When an unpinned list changes, the next request can fail the prefix check on thinking blocks and return a 400 error. Pinning the tool list, itself in beta, keeps a server-side change from altering what Claude receives partway through.

**"A pinned list overrides my allowlist."** Placing a `tools` array in the `mcp_toolset` defines the full set: exactly those entries and nothing more. Your `default_config` and `configs` are then applied to them, so `enabled: false` keeps working. Since the API no longer asks that server for its tools, the response carries no `mcp_tool_listing` block for it.

**"Any header that pins also returns images."** Of the two pinning headers, only `mcp-client-2026-11-21` supports images from MCP tools. Neither `mcp-client-2026-09-15` nor the older `mcp-client-2025-11-20` does. The API still leaves some images out under `mcp-client-2026-11-21`. An image reaches Claude before your code can inspect it and can contain text meant to steer Claude, so connect only trusted servers.

**"The set of servers is fixed at the first turn."** You can add an MCP server partway through a conversation. Send the `inline-tools-2026-09-15` beta header in addition to an MCP header that supports pinned tool lists, meaning `mcp-client-2026-09-15` or `mcp-client-2026-11-21`.